**New to Claude Cowork. How do I give it my funnel export and changelog, and where does the finished write-up end up?**

Set a working folder. Drag the files you'll use into one folder on your machine, then point Claude at that folder. For a metrics narrative, the inputs are the Amplitude or Mixpanel CSV export, the changelog if it is a flat file, and optionally last week's narrative for comparison. An example folder named `Product / metrics / wk17` holds:

```
amplitude-activation-funnel-wk17.csv
looker-retention-by-plan.csv
changelog-apr.md
narrative-wk16.md   (optional)
```

Claude reads from this folder and writes its output, the narrative and the chart images, back to the same place.